# Design note: a CI/CD pipeline that calls an MCP server with a client secret

**Context.** A deployment pipeline invokes a Model Context Protocol (MCP) server during automated runs, when no person is present. CI/CD pipelines are one of the workloads suited to the MCP OAuth Client Credentials extension, along with scheduled or event-driven background services, server-to-server integrations without an end user, and daemons or long-running workers that need persistent access to MCP resources. The standard MCP authorization flow would be the choice only if a human user had to authorize access explicitly.

**Approach.** The pipeline authenticates as an application. Its credentials are application-level (a client ID and secret, or a signed JWT assertion) rather than delegated by a user, and the authorization server issues a token directly, without a browser redirect. This design uses the client secret. The pipeline sends `POST /token` straight to the authorization server's token endpoint:

```
grant_type=client_credentials
client_id + client_secret
resource=<MCP server URI>
```

The returned `access_token` is then sent as a Bearer token in MCP requests.

**Risk.** A client secret is long-lived and grants access with no user interaction. Anyone who obtains a leaked secret can silently authenticate as the pipeline until the secret is rotated.

**Mitigations.**

- The secret lives in a secrets manager. It never appears in source code or in environment files checked into version control.
- Rotation happens on a regular schedule, and immediately after any suspected compromise.
- The credentials are scoped to the minimum permissions the pipeline requires.
- A JWT assertion replaces the secret when that becomes possible, because assertions are the preferred format.